On a code-review screen that Ingrid is building, an engineer has already picked Python as the language and is now typing `fla` in the framework box. Ingrid's app is a Model Context Protocol (MCP) client, and she wants the server to take the earlier choice into account.

A `completion/complete` request can complete one prompt argument in light of a resolved one. Under MCP schema version 2026-07-28, the `params` look like this:

```json
{
  "_meta": {
    "io.modelcontextprotocol/protocolVersion": "2026-07-28",
    "io.modelcontextprotocol/clientInfo": {
      "name": "ExampleClient",
      "version": "1.0.0"
    },
    "io.modelcontextprotocol/clientCapabilities": {}
  },
  "ref": { "type": "ref/prompt", "name": "code_review" },
  "argument": { "name": "framework", "value": "fla" },
  "context": { "arguments": { "language": "python" } }
}
```

`ref` names the prompt, `argument` holds the value to match, and the optional `context.arguments` carries the resolved `language`. The `_meta` parameter is required alongside them.